An events company is building a small internal catalog of how planners use Claude in their budget spreadsheets, pitch decks, briefs, and email. The developer shelved the idea in the summer because the endpoints he needed were in beta, and his manager asks whether that has changed.

It changed on September 24, 2026. The Compliance API local session endpoints, which cover sessions on users' machines, came out of beta for Claude for Microsoft 365 sessions in Excel, PowerPoint, Word, and Outlook. Those four apps match the catalog's needs.

These sessions are identified by `product_surface` values beginning with `office_agents`. The catalog should therefore test for that prefix and not compare against one exact string. The announcement was limited to these Microsoft 365 sessions, so the developer should not read it as covering sessions with any other `product_surface` value.